**Q: Were any outliers thrown out of Anthropic's Claude Sonnet 5 test on changing effort and tools mid-session? I'm wary of tidy averages.**

The notable one was kept in. In the August 24, 2026 triage-agent test, one arm switched effort and added a tool partway through the session, breaking the prompt cache. One of its five sessions cost just $0.82 USD: after compaction (the summary of its long context), Claude Sonnet 5 mis-called the search tool in that session and got empty results.

With that session included, the arm averages $0.95 USD per session. Leaving it out lifts the average to $0.98 USD, so its inclusion makes mid-session changes look slightly cheaper.